Organization settings > Artifacts is where Claude Design is switched on for Team and Enterprise plans. An owner of the organization makes this change. Claude Design is the feature that builds prototypes on a canvas from a description in a conversation, and members on these plans who don't see it offered anywhere need an owner to enable it in that settings area.